How does a developer who uses Linked billing on Claude Platform identify the customer to bill? The answer is the user profile, the same record that lets Anthropic tell one end customer's Claude API requests apart from other traffic. Creating profiles and sending their IDs on requests does not, on its own, alter pricing or billing.